**Our internal relay takes mail without a login. Should I leave `username: mailer` in the self-hosted Claude Managed Agents settings and just skip the password?**

No. For an SMTP server that needs no sign-in, delete `username` from the `mail` settings and set no password. The username and password go together: set both or neither, because with only one of them the self-hosted Claude Managed Agents server can't send email.

If you later move to an SMTP server that does require sign-in, add `username` back under `mail` and set the password as `CMA_MAIL__PASSWORD` in the server's environment. The password is an environment-only setting, so it doesn't belong in the settings file with the other `mail` values.